# Comparing the two list operations in the Claude API's RBAC Roles reference

Two operations in the RBAC Roles reference of the Claude API have names that begin with "List RBAC Role", and they answer different questions. An RBAC Role is a role in an organization that grants permissions. One operation lists the roles, and the other lists the permissions that one role grants.

| | List RBAC Roles | List RBAC Role Permissions |
|---|---|---|
| Method | GET | GET |
| Path | `/v1/organizations/rbac_roles` | `/v1/organizations/rbac_roles/{rbac_role_id}/permissions` |
| What is listed | RBAC Roles in the organization | Permissions that an RBAC Role grants |
| Placeholder in the path | None | `{rbac_role_id}` |

Scope is the main difference. List RBAC Roles concerns the organization, so its path ends at `rbac_roles`. List RBAC Role Permissions concerns one role, so its path carries that role's ID in the `{rbac_role_id}` position and ends in `permissions`. A question about which roles an organization has goes to the first endpoint, and a question about what a particular role grants goes to the second.

The same reference defines a type called `RBACRoleSource`. It is neither of the two lists and has no path of its own. The definition reads:

```
RBACRoleSource = RBACRoleSourceBuiltIn or RBACRoleSourceCustom
```

A value of this type is one of two variants. The first is `RBACRoleSourceBuiltIn` and the second is `RBACRoleSourceCustom`.